"What do we actually get if they say yes?" asks a developer at a furniture manufacturer, whose sales team drafts quotes in a vendor's Claude-powered tool. The vendor has asked the company to apply to Anthropic through a link to the Verification Portal, Anthropic's site for applying to programs. Approval can bring two things to requests sent through that vendor. The first is a data retention exemption: Covered Models, meaning the models that require data retention, run under the vendor's Legacy zero data retention (Legacy ZDR). That exemption applies only if the vendor has Legacy ZDR and has completed its own steps with Anthropic. The second is Enterprise Frontier Safeguards (EFS, in beta), which the requests get if the vendor supports it. The developer should confirm both points with the vendor.